Problem Awareness, Platform Awareness, and Task Delegation are three things that a creator learns to bring to a real project in Claude Academy's course "AI Fluency for creative work". Taken together, they make up one competency of the AI Fluency Framework, the one called Delegation, which sits beside Description, Discernment, and Diligence.